# How the classes of the Zoom Video SDK for Windows are organized

The Windows Video SDK API reference shipped with the partner-built Zoom plugin in anthropics/knowledge-work-plugins groups the SDK's classes into families. This passage covers the core classes, the helpers and the settings helpers.

Five classes form the core. `IZoomVideoSDK` is the main singleton object, responsible for session creation, callbacks and features. `IZoomVideoSDKSession` exposes session information, and `IZoomVideoSDKDelegate` carries the event callbacks for session events. A participant is represented by `IZoomVideoSDKUser`, while `IZoomVideoSDKUserHelper` handles user management.

Helpers each cover one feature area. Audio controls belong to `IZoomVideoSDKAudioHelper`, video and camera controls to `IZoomVideoSDKVideoHelper`, and screen sharing to `IZoomVideoSDKShareHelper`. Chat messaging uses `IZoomVideoSDKChatHelper`, and the command channel is `IZoomVideoSDKCmdChannel`. Cloud recording goes through `IZoomVideoSDKRecordingHelper` and phone dial-out through `IZoomVideoSDKPhoneHelper`. The whiteboard and annotations have `IZoomVideoSDKWhiteboardHelper` and `IZoomVideoSDKAnnotationHelper`.

Further helpers deal with streams and session structure. `IZoomVideoSDKLiveStreamHelper` provides RTMP live streaming, `IZoomVideoSDKIncomingLiveStreamHelper` covers an incoming live stream, and `IZoomVideoSDKRTMSHelper` covers real-time media streams. Live transcription has `IZoomVideoSDKLiveTranscriptionHelper`. The family also contains `IZoomVideoSDKCRCHelper`, `IZoomVideoSDKNetworkConnectionHelper` for the network connection, and two subsession classes, `IZoomVideoSDKSubSessionHelper` and `IZoomVideoSDKSubSessionManager`.

Settings are kept in a group of their own. `IZoomVideoSDKAudioSettingHelper`, `IZoomVideoSDKVideoSettingHelper` and `IZoomVideoSDKShareSettingHelper` cover audio, video and share settings respectively, and `IZoomVideoSDKTestAudioDeviceHelper` is for audio device testing.